**The same routine when the discussion lives in Slack**

Owen is an office manager whose team has been chatting in Slack about holding a workshop. Dates, head counts and wishes are scattered across the discussion, and he has been asked to find a place and draw up a plan. He has seen Claude turn text messages into notes and assumes that it only works with texts.

Claude's workflow of reading messages, researching and saving a note applies to other connected communication tools as well, including Slack. With Slack connected, and with the "Read and Write Apple Notes" extension of Claude for Desktop on a Mac for saving the result, Owen can ask: "My team's been chatting about a workshop in Slack. Read those messages, research venue options nearby, and save a planning timeline to my Notes." Claude reads the discussion, looks up venues and writes the timeline to Notes.